**Q: How is a Security posture attestation organized in storage? One record per control, or something more?**

Anthropic stores the latest attestation for each security control, and it holds that attestation in two parts. The first part is the fields, which are the structured details such as the control, the attested value, and who attested. The second part is the comment. When someone attests, the Security posture page in claude.ai can ask a question, and the written answer saved along with the attestation is the comment. The split matters because the two parts can be treated differently: with customer-managed encryption keys (CMEK), for example, the comment is encrypted with your key once it takes effect and the fields are not.